`user.message` is the right starting event for a Claude Managed Agents scheduled deployment (beta) whose work is changing records in outside systems, for example filing, escalating or closing tickets. Such a run leaves no artifact for the grader to score. The exception is narrow: a run that produces a report, a dataset or a PR keeps its `user.define_outcome` start even when it later emails or posts the result.